Steve Klementowski, VP of AI at Cyera, said the company had connected 40 tools to Claude and had built four or five homegrown MCP (Model Context Protocol) servers of its own. He contrasted this with tools that have AI built in, which he said are sometimes good for working in that one tool. In his view the connected setup is "tough to replicate," because a company "can only create so many central focal points."